A controller at a growing manufacturer keeps subsidiary filing dates in three spreadsheets and a wall calendar. He wants everything in one place, and he does not want to run a heavy system to get it.

The entity-compliance skill, part of the corporate-legal plugin in Anthropic's anthropics/claude-for-legal repository, addresses the cause of the sprawl. Annual reports, franchise taxes, Statements of Information and biennial filings vary, because every entity in every state has its own schedule and its own consequences for missing a deadline. The skill keeps a single YAML tracker, `compliance-tracker.yaml`, that records what is due, when, and for which entity. It is lightweight by design: the tracker is a file he owns, Claude updates it on command, and he exports it when he needs to share it, using the `--export` flag for a CSV or table.